An alumni-network assistant has a maintenance script, written in Go, that is supposed to export every stored token to a backup file. Its author finds nothing secret to export in the API responses.

The script can't work as planned. In Claude Managed Agents vaults (beta, header `managed-agents-2026-04-01`), which hold each end user's third-party credentials, the secret values you supply are sensitive, write-only fields and are never returned in API responses. Five fields behave this way, under names that vary by SDK language:

| Field | Java, PHP | C#, Go |
|---|---|---|
| `token` | `token` | `Token` |
| `access_token` | `accessToken` | `AccessToken` |
| `refresh_token` | `refreshToken` | `RefreshToken` |
| `client_secret` | `clientSecret` | `ClientSecret` |
| `secret_value` | `secretValue` | `SecretValue` |

The Go code can set `AccessToken` or `SecretValue` when it creates a credential, but it can't read either back afterward. The developer should drop any feature that depends on retrieving these values from the vault.